**Q: Does Claude for Legal's litigation plugin watch court dockets on a schedule? I heard it did. Also, what does setup ask about?**

You heard right. The litigation-legal plugin in Anthropic's Claude for Legal repository includes docket-watcher, a scheduled agent that monitors court dockets for filings and deadlines. It is listed as scheduled, without a slash command of its own.

Setup happens through the plugin's cold-start interview:

```
/litigation-legal:cold-start-interview
```

For litigation, the interview covers three subjects: risk, landscape and house brief style. Claude for Legal's practice-area plugins are each built around a cold-start interview that learns your playbook and a `CLAUDE.md` practice profile that every skill reads from.